Samuel handles deployments for a consultancy and runs the same Zoom bot in testing and in live use. He wants it to give up quickly in tests and persist longer in real meetings, without editing C++ for each setup.

The Zoom plugin's Meeting SDK Bot (Linux) guide recommends loading retry settings from environment variables in production. Its `loadConfig()` function starts from the defaults in the `BotConfig` struct and overrides a value when the matching variable is present:

```cpp
if ((env = getenv("BOT_JOIN_RETRY_ATTEMPTS"))) {
    cfg.join_retry_attempts = atoi(env);
}
```

It reads four variables, and any left unset keeps its default. For development and testing, the guide's fail-fast example sets all four:

```bash
export BOT_JOIN_RETRY_ATTEMPTS=2
export BOT_JOIN_RETRY_INTERVAL_MS=10000   # 10s
export BOT_RECONNECT_MAX_ATTEMPTS=1
export BOT_RECONNECT_BASE_DELAY_MS=1000   # 1s
```

The first pair governs joining and the second governs mid-meeting reconnection. Samuel exports different values on each server.